**I already send `compact-2026-01-12` from my Go client. Does that one beta also cover clearing tool uses and clearing thinking on the Claude API?**

It doesn't. `compact-2026-01-12` is the beta for compaction. The other two context-editing types in the Anthropic Go SDK, `BetaClearToolUses20250919EditParam` and `BetaClearThinking20251015EditParam`, require the beta `context-management-2025-06-27`. Set it on `anthropic.BetaMessageNewParams` as a string:

```go
Betas: []anthropic.AnthropicBeta{"context-management-2025-06-27"},
```

The SDK also names it with a constant:

```go
Betas: []anthropic.AnthropicBeta{anthropic.AnthropicBetaContextManagement2025_06_27},
```

The rest of the setup follows the same pattern as compaction. The edit goes into `ContextManagement.Edits`, and the request goes through `client.Beta.Messages.New`.